**Self-check: using and observing a research agent**

A literature-review agent on Claude Managed Agents (beta, header `managed-agents-2026-04-01`) has a `multiagent` block of type `multiagent_20261001`. It has `workflows` enabled, so it can write a program that runs many agents in the background (a workflow run), and its advisor, the model its primary thread consults mid-turn, is `claude-opus-5-6`. Amazon Bedrock supports neither this type nor advisor models.

**1. Which special session type does a workflow-capable agent require?**
None. Create the session as for any other agent, then describe the work in a `user.message`.

**2. The system prompt covers runs already. Can a user still ask for one on a particular job?**
Yes. The `user.message` can request a run, and the agent determines whether and when to start it.

**3. Why not tell the agent to use a run for everything?**
All the agents in a run consume tokens. A better prompt names both sides: start a run to read more than a few papers in parallel and combine the findings, and read one or two papers directly.

**4. The team wants to display the advisor's words. What stands in the way?**
`claude-opus-5-6` returns redacted results, so the client receives only `[{"type": "redacted"}]`. An advisor that returns plaintext, Claude Opus 4.8 for instance, delivers readable text on the event stream. That choice isn't always open, as some agent models can pair only with advisors whose results are redacted.

**5. Where does advice appear besides the primary thread's `agent.thread_message_received` event?**
In the advisor thread's own event list, as an `agent.thread_message_sent` event. Redaction applies there as well.

**6. Does a plaintext advisor such as Claude Opus 4.8 expose its thinking?**
No. Advisor thinking is never surfaced.